**Q: Since an AI is doing the scoring, I can treat its ratings as fully dependable, can't I?**

Not entirely. Claude Academy's course on Claude with Google Cloud's Vertex AI cautions that model graders, which use another AI model to assess output quality in prompt evaluation, can be somewhat capricious and might benefit from better guidance. They remain worth using, because they provide a starting point for objective evaluation that you can iterate on and improve. The course's advice for the grading prompt is to make it comprehensive, with a clear role, the original task, the solution to evaluate and specific output format requirements, and to request strengths, weaknesses and reasoning along with the score.